**Can I edit the instructions of an existing Claude Tag routine?**

*"I assumed I could tell Claude to tweak what our weekly digest covers, the same way I changed its time last month. Is that right?"*

Not quite. Claude Tag treats timing and content differently. A routine, meaning a standing job Claude runs for a Slack channel, can be rescheduled, paused or stopped by naming it and the change. Altering the work itself is a two-step process: ask Claude to stop the current routine, then create a new one with the updated instructions. Set up that replacement from the channel where you want the results to appear. For example, send "disable the Friday rollup", then post a fresh message describing the schedule and the new digest contents.